A dental-practice booking service has a nightly job that needs to create workspaces for new clinic groups, and its developer, Ngozi, plans to script the job's keyless access to the Claude API.

That access comes from a Workload Identity Federation rule, which lets a workload exchange its own identity token for a short-lived access token. The rule's `oauth_scope` limits what that token can do. Through the Claude API, only two values are possible: `workspace:developer` and `workspace:inference`. A rule carrying any other scope has to be managed in the Claude Console.

Workspaces are organization resources, so the job needs `org:admin`. Ngozi therefore creates this rule in the Claude Console and targets a service account whose `organization_role` is `admin`, since the default `developer` isn't enough. Rules for ordinary deploy jobs can stay in Anthropic's Terraform provider, with a line such as `oauth_scope = "workspace:developer"`.